**`system.message` and the primary-thread rule**

`system.message`, the event that adds system-level context to a Claude Managed Agents (beta) session, lands on the primary thread and nowhere else. One consequence concerns validation. When the API decides whether mid-conversation system injection is supported, it looks at the agent's primary model. Models used by subagents aren't checked, so they can't cause the event to be rejected with `model_does_not_support_mid_conversation_system`.